`aws-external-anthropic:GetBatchInference` opens two Message Batches routes on Claude Platform on AWS: `GET /v1/messages/batches/{id}` for a batch's metadata and `GET /v1/messages/batches/{id}/results` for its results. Granting this IAM action always grants both routes. The managed policies `AnthropicReadOnlyAccess`, `AnthropicInferenceAccess` and `AnthropicLimitedAccess` include it through their `Get*` wildcards, so principals holding any of those policies can download batch results.